**Brief for an outside QA tester: our Claude connector sign-up flow**

Thanks for helping, Mihai. You're checking sign-up from our connector, a feature of the Signing in with Claude beta. When a person adds our connector, Claude can show a dialog box offering **Continue with Claude**. You'll use the connector's test page on claude.ai.

**Your Claude account.** It must be able to add connectors, and it should be on a Free, Pro, Max, or Ultra plan if possible. Please avoid your agency's Team account: on Team and Enterprise plans, the test might be blocked or might add our connector for the whole organization.

**What we do before deploying.** Our OAuth app's **Who can link** setting reads **Test users only**, so send us your Claude account's email address and we'll put it on the **Test users** list. Our Claude sign-in button is hidden behind a cookie check, because otherwise every visitor would see a button that fails for them. We'll confirm with you that our login page recognizes your browser as a tester's.

**Start clean.** Our product must have no account under that email address, so that the test creates a new one. Use a browser that isn't logged in to our product.

**First pass, as a new user.** On the test page, click **Connect**, then **Continue with Claude**, and complete the connection. The pages should match those on our test server, which we'll show you beforehand.

**Second pass, as a returning user.** Log out of our product, go back to the test page, click **Test again** and **Continue with Claude**, and complete the connection. Tell us whether you land in the same account.

**When you finish.** Remove the connector from Claude and log out. The account that your test created in our product also has to be deleted, and we'll handle that.